**Q: We never set `desktopHome` in our third-party Claude Desktop deployment, and we do set `chatSessionRetentionDays`. So new conversations are covered by that retention period, correct?**

**A:** Not all of them. Claude Desktop v4.16336.0 (2026-11-03) made a breaking change for third-party (3P) deployments: an unset `desktopHome` reads as `standard` at launches after 12:00 PM PT on November 10, 2026. That holds even where `chatSessionRetentionDays` is set. New conversations that are Cowork tasks are deleted according to `coworkSessionRetentionDays`, and `chatSessionRetentionDays` does not apply to them. Set both `chatSessionRetentionDays` and `coworkSessionRetentionDays` so that chats and Cowork tasks each have a retention period.